**"Connections left" for the Claude apps gateway**

Connections left is the share of a PostgreSQL database's capacity that the Claude apps gateway can use. Take the database's `max_connections`, then subtract what the database reserves and what other clients hold. PostgreSQL reserves `superuser_reserved_connections`, three by default, and a managed service can reserve more, so check its documentation. An autoscaling maximum of six, two rolling-update extras, and the default `store.max_connections` of five fit a database with `max_connections` of 50 and two connections held by other clients:

```text
needed: (6 + 2) × 5 = 40
left:   50 − 3 − 2 = 45
```